**Asking one question about many files with code execution**

Twelve CSV files and one question can travel together in a single Messages API message. After each file is uploaded with the Files API, the program has twelve file IDs, and it places all of them alongside the question, each in a block of its own. The files get loaded onto the container of the code execution tool, so the Python that Claude writes is able to open them. The per-file block is called `container_upload`.